Session IDs like `cse_01WpQrStUvXyZaBcDeFgHjK6` arrive inside a `data` array, next to a `next_page` token for fetching further results. That is the response shape a Claude Enterprise organization gets when it lists cloud sessions from the shell. With a Compliance Access Key scoped to `read:compliance_user_data` in the `x-api-key` header, the following cURL command retrieves sessions created on or after June 1, 2026 from the Compliance API remote session list:

```bash
curl --fail-with-body -sS -G \
  "https://api.anthropic.com/v1/compliance/apps/sessions/remote" \
  -H "x-api-key: $ANTHROPIC_COMPLIANCE_ACCESS_KEY" \
  -H "anthropic-version: 2026-10-21" \
  --data-urlencode "created_at.gte=2026-06-01T00:00:00Z" \
  --data-urlencode "limit=100"
```